**Six thousand small files exceed the plugin upload cap**

A plugin of 6,000 tiny files totaling 30 MB fits both size ceilings, 200 MB for the request body and 200 MB for the uncompressed total, yet it is over the 5,000-file cap. Anthropic can raise that cap. It can also raise the ceiling of 1,000 plugins per marketplace, a count that takes in plugins the API does not list. These figures are the size and count limits on uploads through the Plugins API, which Claude Enterprise organizations use to publish plugins and versions.